**Tracing an expensive session back to its creator**

*One Claude Managed Agents session cost far more than the rest this week. I figured I'd have to dig through usage reports to learn who launched it. Any quicker route?*

You can skip the reports. Go to the Sessions page in the Claude Console at `platform.claude.com/sessions` and read the **Created by** column, which shows who started each session. The same list covers every session in the workspace and includes status, agent, token usage, cost and creation time, so you can match the costly session to its creator in one place. Selecting a session opens the session viewer, a beta tool that only Developers and Admins can access.